A small company selling a meal-planning app has only a Claude Console organization, with no parent organization above it. The developer has switched on the Compliance API and can read activity events, then tries the chat and file endpoints and receives a 403. She goes looking for the more powerful key that would unlock them.

That key is a Compliance Access Key, and her organization can't create one. The restriction applies to any standalone Claude Console organization, meaning one with no parent organization. The content endpoints require a scope such as `read:compliance_user_data` that only a Compliance Access Key can carry, so those endpoints are not available to her.

Her tooling should be planned around the Activity Feed, the record of organization activity. She reads it with a Console Admin API key that an organization admin created while the Compliance API was enabled, which gives the key `read:compliance_activities`.